Pickup reminders for a laundry service are written by Claude Haiku 4.5. The developer is moving the job from Amazon Bedrock to Claude Platform on AWS and is staring at a long model name full of prefixes, a date and a version suffix, unsure which pieces to keep.

On Claude Platform on AWS the ID is simply `claude-haiku-4-5`. The same model is named differently on each platform:

| Platform | Claude Haiku 4.5 model ID |
| --- | --- |
| Claude Platform on AWS | `claude-haiku-4-5` |
| Amazon Bedrock (`bedrock-mantle`) | `anthropic.claude-haiku-4-5` |
| Amazon Bedrock (`bedrock-runtime`) | `anthropic.claude-haiku-4-5-20251001-v1:0`, with a `us.` or `global.` inference profile prefix |

The long name in the laundry job is the `bedrock-runtime` form, so the inference profile prefix, the `anthropic.` prefix and the `-20251001-v1:0` ending all go. A job coming from `bedrock-mantle` would only drop `anthropic.`.